**Q: With Anthropic's productivity plugin installed, how is Claude supposed to work out what my office shorthand means?**

The plugin's memory-management skill, in the GitHub repository anthropics/knowledge-work-plugins, tells Claude to always decode shorthand before acting on a request. It sets out a four-step tiered lookup:

1. `CLAUDE.md`, the working-memory file called the hot cache, is checked first and is meant to cover 90% of cases.
2. `memory/glossary.md`, the full glossary, comes next if the term is not in the hot cache.
3. `memory/people/` and `memory/projects/` supply rich detail when it is needed.
4. If the term is still unknown, Claude asks the user so that it can learn it.

In the skill's made-up example, "todd" and "PSR" resolve in `CLAUDE.md`, while "oracle" is found only in the glossary.